**Thinking: eligibility and availability at a glance**

Thinking, the feature that lets Claude reason through a problem before answering, is eligible for zero data retention (ZDR), with restrictions that apply to Covered Models. It is stable on each of these platforms:

- Claude API
- Claude Platform on AWS
- Amazon Bedrock
- Amazon Bedrock (bedrock-runtime)
- Microsoft Foundry
- Claude Models on Google Cloud (Anthropic managed)
- Claude Models on Google Cloud (Google managed)